# Memory stores in Managed Agents on Amazon Bedrock

A `memory_store` on Amazon Bedrock is a named container for agent memories. It belongs to Managed Agents, which is part of the beta Claude API. A store has a human-readable name, such as "User Preferences", and an ID that the API uses to address it.

Two separate operations matter when you start working with stores. The first is attachment: a store is connected to a session by listing it in the session's `resources[]` array. The second is retrieval, which returns the object that describes one store. On Amazon Bedrock, retrieval uses this beta endpoint:

```
GET /anthropic/v1/memory_stores/{memory_store_id}
```

The endpoint has exactly one path parameter. `memory_store_id` is a string that holds the ID of the store you want, and these IDs begin with `memstore_`. A complete ID looks like `memstore_01Wf3kQ8tZxB2mVr7HcJ4aNd`, so a request for that store uses this path:

```
GET /anthropic/v1/memory_stores/memstore_01Wf3kQ8tZxB2mVr7HcJ4aNd
```

The call returns a `BetaManagedAgentsBedrockMemoryStore` object. The type name spells out its scope: it is a beta type, it belongs to Managed Agents, and it represents a memory store on Bedrock specifically.

A developer who wants a session to have a store edits `resources[]` for that session. A developer who wants to look at a particular store's record sends the `GET` request with the store's `memstore_` ID in the path.